On a Monday, the operator of a school-timetable generator finished rolling back self-hosted Claude Managed Agents by restoring a database backup. His checklist has one open item: picking the date when old session files may be purged automatically again. His normal rule removes them after 7 idle days.

That purge is idle cleanup, which deletes a session's `/workspace` files once it has been idle for the configured time. Following any restore, it can remove files that are still needed. The waiting period equals the deployment's usual idle limit, counted from the restore, so with a 7-day limit he leaves cleanup off until 7 days have gone by.

A second condition applies separately: on release 0.17.x or earlier, cleanup remains off until he upgrades again. Once both are clear, he copies the files he wants before reinstating the limit, and he watches disk space in the meantime.